**Design note: measure first, then guess, then prompt Claude**

The Claude Cookbook guide "Classification with Claude" (May 19, 2024) builds its Python insurance ticket classifier in a deliberate order. This note records each step and its reason.

**Step one is the evaluation framework.** It exists before any classifier does, so that every later approach can be compared on evidence. It reports overall accuracy and also shows which specific categories are challenging.

**One function scores everything.** `evaluate(X, y, classifier, batch_size)` takes the test texts, the expected labels and a classifier function. It runs the classifier over all examples concurrently, calculates accuracy metrics and generates a confusion matrix. The `batch_size` argument sets the number of concurrent API requests and falls back to the constant `MAXIMUM_CONCURRENT_REQUESTS` when omitted. Because the classifier is an argument, each approach passes through the same scoring code.

**Step two is a classifier with no intelligence.** It picks from `labels`, the list of category names.

```python
def random_classifier(text):
    return random.choice(labels)
```

Running it verifies the framework and fixes a lower bound that real approaches should significantly outperform. It also quantifies the value that context engineering adds.

**Step three brings in Claude.** The guide sets `MODEL = "claude-haiku-5-5"` and writes the category definitions in XML, because that format makes the information easier for Claude to interpret. Encoding information in XML is a general prompting strategy for Claude and is not specific to classification. One definition looks like this:

```xml
<category>
<label>Claims Disputes</label>
<content> Complaints about denied or underpaid claims Requests for reconsideration of claim decisions Inquiries about appealing a claim outcome
</content>
</category>
```